**Controlling what a summary preserves**

A developer whose agent depends on particular information surviving a summary can swap out the default compaction prompt for one that preserves what the agent needs. Keeping the long conversation running also involves taking the compaction block and serializing it back. Both steps belong to server-side compaction in Anthropic's API, as taught in the Claude Cookbook "Context engineering: memory, compaction, and tool clearing" from March 20, 2026.